Claude Marketplace lets eligible enterprise customers apply a portion of their committed Anthropic spend toward the partner agents and products listed there. Anthropic stated this in the Claude changelog on November 4, 2026, when it announced that the Marketplace held over 25 such listings. The arrangement is limited to enterprise customers who are eligible, and it covers part of the committed spend rather than all of it.